`ecdh-sha2-nistp521` is added next to an SSH or SFTP server's existing key exchange methods, not in place of them, when the server needs a key exchange fix for the Claude Desktop security change "Claude may stop connecting to some older servers". Claude for Government and Claude Desktop on third-party (3P) administrators find such servers with this test, rerun after each change:

```bash
ssh -o "KexAlgorithms=-diffie-hellman-*,mlkem*,sntrup*" -o "HostKeyAlgorithms=-ssh-dss*,ssh-rsa*" -p 22 git.example.com
```

The message that calls for the fix is `no matching key exchange method found`.